A freelance data analyst has turned on several skills and plugins in his claude.ai account. On his laptop he has been recreating the same setup by hand for Claude Code in the terminal, and the two keep drifting apart.

Claude Code 2.1.275 (September 17, 2026) added syncing that removes this chore: the skills and plugins enabled on a claude.ai account are synced to terminal sessions signed in with that same account. The condition is the sign-in, so his terminal session must use the account where he enabled them.

Syncing is opt-out, and skills and plugins have separate switches. If he wants to keep account plugins out of the terminal but still receive skills, he sets:

```
syncClaudeAiPlugins: false
```

To stop skills from syncing, the setting is `syncClaudeAiSkills: false`.